The largest codebase transformation Optiver has undertaken, by far, is its migration of an options trading system from C to C++, and the firm would never have begun so massive a project without Claude Code. Both judgments, along with the statement "Claude Code made this migration possible," come from the trading firm's Head of Options Technology, David Gross.